**Repeated approval prompts on Windows after an update**

On his Windows PC, Diego left Claude Code in auto mode to regenerate reports. On version 2.1.232 he came back to find it waiting for approval, again and again, on commands as ordinary as this one:

```bash
cd reports && python summarize.py > out.txt
```

Updating is the fix. Claude Code 2.1.233 (August 14, 2026) fixed a 2.1.232 regression on Windows in which auto mode repeatedly stopped for manual approval on ordinary `cd <dir> && <command> > file` Bash commands.

The same release reverted the 2.1.232 Bash permission changes for Cygwin-style symlinks on Windows and for input redirections (`< file`), noting that a narrower version would return in a later release. Diego runs `claude --version` to confirm that he has moved past 2.1.232.